An administrator at a toy distributor offers to set the limit for prompt checks to 800ms, because the developer's benchmark shows the scan finishing in 750ms. The developer also wants to know what number to request for tool calls.

The service is an AI security server for Inference hooks, a feature limited to Claude Enterprise organizations. Its administrator sets one verdict timeout that covers both prompts and tool call frames, anywhere from 1 to 10,000ms, with 5,000ms as the default. Tool calls have no separate number; only file frames get their own timeout.

The value budgets the entire exchange: connection, TLS handshake, request and response. At 800ms, a 750ms scan leaves 50ms for everything else. The developer should size the timeout from the full round trip, since a timeout is a webhook failure that hands the decision to the organization's failure handling setting.